Priya, a backend developer, is writing a small tool that saves a copy of what an Artifact holds right now. She wants a progress bar, but the response never tells her how many bytes to expect.

That behavior is documented for the call she needs. In the Apps endpoints of the Claude Compliance API, "Download Code Artifact Content" streams an Artifact's current content as the response body:

```
GET /v1/compliance/apps/code/artifacts/{artifact_id}/content
```

The body arrives in chunks with no `Content-Length` header, so her tool cannot take a total size from that header. She reads chunks until the stream ends and shows bytes received in place of a percentage.

The path takes only `artifact_id`, because it returns the current content. A particular version comes from a different endpoint, `GET /v1/compliance/apps/code/artifacts/{artifact_id}/versions/{version_id}`.